**No error for a duplicate tool result, and no effect either**

Sending two results for one custom tool call in Claude Managed Agents (beta) doesn't get the second rejected: the server takes it, and it has no effect. A duplicate can arise in a session without async tools. The client returns `user.custom_tool_result` for an allowed call as soon as `agent.custom_tool_use` arrives, then sees an idle event for that same call and replies again. That idle event can be ignored. It is a `session.status_idle` whose stop reason is `requires_action`.